# Code review: a first research session with the memory tool (Python, Claude API)

The script under review follows the memory demo in the Claude Cookbook's context engineering notebook of March 20, 2026. It uses `memory_20250818`, the client-side tool that lets an agent keep files under `/memories`.

```python
memory = MemoryToolHandler()
S1_TASK = """Compare four model organisms for aging research: C. elegans, mouse,
killifish, and yeast. For each one, summarize lifespan, genetic tractability,
and translational relevance. Read the review documents and save your
comparative findings to /memories so a follow-up session can build on them."""
memory_s1 = run_research_session(
    S1_TASK, memory_handler=memory, max_turns=15, label="memory/s1",
)
for f in sorted(memory.base.iterdir()):
    content = f.read_text()
    print(f.name)
    for line in content.split("\n")[:10]:
        print(f"  {line}")
```

**Wiring.** `MemoryToolHandler` is the notebook's file backend and `run_research_session` is its helper, so both definitions must ship with this script. The API supplies the tool protocol, and the application supplies the storage.

**Prompt.** Keep the last sentence. It gives the agent a destination for its notes and tells it that another session will depend on them.

**Inspection loop.** This works because the files sit in a directory that the application owns. Ten lines are enough for a useful check. In the notebook's run, the saved file started with the list of files read and the line "Session status: COMPLETE — all four reviews read, notes synthesised", then moved into one structured section per organism. A successor session gets both coverage and findings from that layout.

**Missing: evidence of benefit.** One session cannot show it. Add a follow-up task and run it twice at `max_turns=12`, first with an empty handler and then with `memory`, and compare file reads and context size.

**Before production.** Keep the handler's path traversal guard, and add caps on file size and total directory size.